**Q: If there's no playbook to compare against, I figure vendor-agreement-review has nothing to flag. True?**

No. In provisional mode, which you get by saying "provisional" when your practice profile isn't configured, the skill tells Claude to flag common vendor-contract risks from first principles rather than match terms to configured positions. The skill, from the commercial-legal plugin in anthropics/claude-for-legal, names four examples: unlimited liability, no data-breach carveout, uncapped indemnity and auto-renewal without notice. That list ends with "etc.", so it illustrates the kind of risk rather than limiting it. Each finding block from such a run carries a `[PROVISIONAL]` tag.